**I figured the schema type always goes in an `output_config` field, whatever the language. Why can't I find one in our C# call to Claude?**

Each Claude SDK accepts the type in its own spot, and C# takes it as a type argument. For structured outputs (JSON responses that follow your schema), the placements are:

- **C#:** the type argument in `client.Messages.Create<ContactInfo>(...)`.
- **TypeScript:** `output_config: { format: zodOutputFormat(ContactInfoSchema) }`, given to `client.messages.parse()`.
- **Java:** `.outputConfig(ContactInfo.class)` on the params builder.
- **PHP:** `outputConfig: ['format' => ContactInfo::class]`.
- **Go (beta):** a struct pointer at `OutputConfig.Format.Schema`, written `Schema: &contact`, with `client.Beta.Messages.New`.

Underneath, the Claude API receives the schema in `output_config.format`, and the SDK helpers set that field for you.